**How to prepare for the Commercial Counsel Plugin's cold-start interview**

After installing the commercial-legal plugin from Anthropic's anthropics/claude-for-legal repository, run the cold-start-interview skill first. Its description says no other skill should run on a fresh install. It interviews your commercial contracts team and writes a team practice profile describing how you work.

```
/commercial-legal:cold-start-interview
```

**Collect signed agreements.** The skill tells Claude to ask for seed documents, meaning examples of your real work. Have 5-10 recent signed agreements ready. A larger set is better, and 20 gives a clearer pattern.

**Find your escalation matrix.** It is requested only if one exists.

**Choose how to hand the documents over.** File paths, Google Drive links and record IDs from your CLM (contract lifecycle management system) are all accepted.

**Answer about your own team.** The interview's purpose is to learn how your team does commercial contracts, not how they are done in the abstract. The skill's goal is that the lawyer feels they have onboarded a sharp new paralegal. You should not meet a YAML config file at any point; the result is a plain-English document about your team that you can edit.

**Read integration marks carefully.** When the skill probes connected tools, ✓ is reserved for a connector whose MCP (Model Context Protocol) tool call actually succeeded. A ⚪ marks one that is configured but untested, and it comes with a one-line how-to for confirming it. The skill forbids a ✓ based only on `.mcp.json` declarations, because that would mislead you into believing a tool is wired up when it is not.